**A path lookup that can be deleted**

The service-desk agent for a chain of bicycle repair shops keeps notes about each shop's suppliers between sessions. Its developer is about to write TypeScript that finds where those notes land on disk and registers each folder so the file tools may open it.

That code is unnecessary with `EnvironmentWorker`, the helper in the Python, TypeScript and Go SDKs that handles polling, setup and tool runs for self-hosted Claude Managed Agents environments (beta). The notes live in a memory store, and the worker keeps a local copy of each attached store at `/mnt/memory/<store>/`. `EnvironmentWorker` adds those directories to `allowedRoots` (Python: `allowed_roots`; Go: `AllowedRoots`) itself.

That option names the directories outside the working directory that `read`, `write`, `edit`, `glob` and `grep` can reach. The developer lists no memory store paths in it.